**Stating explicitly that your organization pays**

A back end built on Linked billing (beta, Claude API) can declare in the request body that its own organization pays, while still naming the customer's user profile. This Python SDK example sends such a request to `claude-opus-5-6`:

```python
import anthropic

client = anthropic.Anthropic()

message = client.beta.messages.create(
    model="claude-opus-5-6",
    max_tokens=1024,
    messages=[{"role": "user", "content": "Hello, Claude"}],
    betas=["user-profiles-billing-2026-10-01"],
    user_profile_id="uprof_01HV9Z",
    billing_policy={"type": "billing_policy", "bill_to": "self"},
)
```

The `betas` line can't be dropped. An explicit `bill_to` of `"self"` is accepted as a beta parameter, so it needs the `user-profiles-billing-2026-10-01` header.